# Briefing: The Meeting SDK Web Preflight Runbook in the Zoom Plugin for Claude

The Zoom plugin is a partner-built Claude plugin for planning, building and debugging Zoom integrations, kept in the anthropics/knowledge-work-plugins GitHub repository. Its Meeting SDK Web skill includes a file called `RUNBOOK.md`, titled "Meeting SDK Web 5-Minute Preflight Runbook". Its opening instruction is short: "Use this before deep debugging."

**Status of the file.** The runbook describes itself as an operational convention that is recommended. It is not a required skill file, and the entrypoint of the skill is `SKILL.md`.

**What it covers, in order.**

1. Confirm the integration surface.
2. Confirm the required credentials.
3. Confirm the lifecycle order.
4. Confirm event and state handling.
5. Confirm cleanup and upgrade posture.
6. Run quick probes.
7. Apply a fast decision tree.
8. Consult source checkpoints, a closing list of official Zoom docs and raw docs in the repository.

**Where it starts.** The first check asks what kind of integration is being debugged. The developer confirms that the app embeds the meeting through the Meeting SDK for Web and does not rely only on a REST `join_url`. The same check notes that wrapper platforms, listed as Web, React Native and Electron, call for additional runtime and bridge checks.

**A standing caution.** SDK and API names can drift from one version to another, the runbook warns. Before a release, current names should be validated against the docs or raw docs. One of the official references it lists is https://developers.zoom.us/docs/meeting-sdk/web/, and the matching raw copy sits at `raw-docs/developers.zoom.us/docs/meeting-sdk/web/`.